Double-encoding is the step that the Zoom plugin's Recording Download Pipeline guide calls for when a Zoom meeting UUID contains `/` or `//`. It means applying `encodeURIComponent` to the UUID and then applying it again to the result. The output, `encodedUuid`, is what goes into the recordings API URL, `https://api.zoom.us/v2/meetings/${encodedUuid}/recordings`.

```javascript
// Double-encode UUID if it contains / or //
const encodedUuid = encodeURIComponent(encodeURIComponent(meetingUuid));
```